Whether a Claude artifact may leave the organization is an owner's decision on Team and Enterprise plans. A new Team starts with a split default. Users can invite outsiders by email from the start, since email invitations outside the organization, which are in beta, begin turned on. The other control begins turned off unless the Team came from upgrading a Pro, Max, or Ultra account in place, and that control is called External sharing.